**Owner and Primary Owner access to a tunnel's page**

Owner and Primary Owner are the roles that open an MCP tunnel's page for a Claude Enterprise organization. The path in claude.ai is **Organization settings > Tunnels**, at https://claude.ai/admin-settings/tunnels. Two repair actions carry a condition: running setup and revoking a certificate authority (CA) are done only when a step or fix sends you to them.